The build variance measurement is a check run before round 1 of an eval hill-climb on a Claude-powered app, for flows where the tuned prompt generates the artifact that gets scored. It has three parts: leave the prompt unchanged, rebuild the baseline artifact two or three times, and score every build in the same way. Whatever spread appears among those scores came from the generation process alone. That spread is the floor: the effect of a single edit has to clear it to be distinguishable.